`## Plant context` is the block that holds a plant's profile, and the `morning-plant-pulse` skill in Anthropic's Claude for Manufacturing plugin reads its production-day range from it. The chain never modifies this block. A change to it takes two turns and an approval, and the pulse is built to run unattended, when no person is there to give that approval.